`sandbox.excludedCommands` and `sandbox.failIfUnavailable` are two Claude Code settings for the sandbox, the feature that isolates Bash commands from your filesystem and network. The first names commands that Claude Code can run outside the sandbox. The second makes Claude Code refuse to start when the sandbox fails its startup check, except in an Anthropic-hosted environment. Both keys are accepted in any settings file: user (`~/.claude/settings.json`), project (`.claude/settings.json`), local (`.claude/settings.local.json`) or the managed settings an organization deploys.